**Am I right that Social Posts Skills - Automations.app ships without any networking code or usage tracking of its own?**

Yes, going by its listing in the Claude marketplace. The listing's words are "Instruction-only; no built-in network client or telemetry." In other words, the plugin's 15 Agent Skills for organic social posts consist of instructions. The plugin includes no network client, which is a component for making connections to outside services, and no telemetry, which is the automatic collection of usage data. That description is the listing's own claim about the plugin.